A typo in a key of a Claude Code marketplace file, such as `descripton` written for `description`, loads silently. Claude Code skips any key in `marketplace.json` that it doesn't recognize, whether at the top level or inside a plugin entry, instead of rejecting it. To see those keys, run `claude plugin validate <path>`, which prints one warning per unknown key.